**Making a Linux shell find the Claude Science command**

The retired Claude Science desktop app puts its Linux command in `~/.local/bin`, and a shell can locate it by name only when that folder is part of PATH. Edit your shell profile so PATH includes `~/.local/bin`, and then start a new terminal. Without that entry, typing `claude-science` produces the shell error `command not found`.